**Decision guide: does the Atomic Agents plugin fit your project?**

The Atomic Agents plugin appears in the Claude marketplace (claude.com/marketplace/plugins/atomic-agents). The questions below match a project against what the plugin's listing says it offers.

**Which framework are you building on?**
Start here, because the plugin is described in terms of one framework. Its listing presents it as a comprehensive development workflow for creating AI agents with the Atomic Agents framework, from which the plugin takes its name. A project that uses that framework is the case the listing addresses.

**Which part of the work do you need help with?**
The plugin includes specialized agents, meaning agents that come with the plugin and are directed at particular development tasks. The listing names four such tasks:

- If you are designing schemas, the specialized agents cover schema design.
- If you are deciding how the project should be structured, they cover architecture planning.
- If you have written code and want it examined, they cover code review.
- If you are building tools, they cover tool development.

**Do you want guidance and checks along the way?**
Three further features are listed for developers working with the Atomic Agents framework. Best practice validation is one, and the listing also puts it in its brief summary next to "specialized tools." Guided workflows are another. The remaining feature is a set of skills that the listing describes as "progressive-disclosure skills."

**Reading your answers**
The listing's description matches a project that uses the Atomic Agents framework and needs help with schemas, architecture, code review or tools, or that wants guided workflows and validation against best practices.